**Telling automatic approvals apart from other outcomes**

A spend limit increase request may be settled by an approve or deny call to the Claude API's beta Spend Limit Increase Requests endpoints, by an admin acting in claude.ai, or by Anthropic. All three cases are reported under the same resolution, `decision`. The only case reported differently is a request that the organization's auto-approval setting approved automatically, and its resolution in `BetaSpendLimitIncreaseRequestResolution` is `auto_approval`.